Two destinations receive memory store errors in self-hosted Claude Managed Agents (beta): the worker's log and the agent's tool results. If a tool error came back to the agent, the cause was a write that a read-only store refused. If the log holds an entry and the work item also failed, the worker was unable to mount the store at claim time. A log entry that the session knows nothing about can also be a sync failure, since the worker records those only in its log.